**Safe moment to email the customer their report?**

*Our Claude Managed Agents (beta) session uses dynamic workflows to process a few hundred documents. I currently send the email when the last run ends, and sometimes the agent hasn't responded yet.*

You're sending one step early. When a workflow run ends, the server gives the agent an ending notice, and the agent takes a turn on it. The session holds back any `session.status_idle` with `stop_reason` `end_turn` until the agent has read that notice. The work is therefore finished at the first `end_turn` idle that arrives with no run open, and that is your trigger.

One exception applies: an idle caused by your own request, such as an interrupt, doesn't count as that signal.